**Running Claude Code through AWS, Google Cloud or Microsoft: can servers supply skills?**

Teams that reach Claude through Microsoft Foundry, Claude Models on Google Cloud (Anthropic managed), Google Cloud's Agent Platform, Claude Platform on AWS, or Amazon Bedrock can use skills delivered by Model Context Protocol servers once an administrator enables them. The minimum version is Claude Code v2.1.347. The model must be a Fable model, or Claude Opus 4.8, Sonnet 5, Haiku 5.5, or later, and the session type must be supported; `claude -p`, GitHub Actions and the Agent SDK are not. The feature is called MCP skills.